**I set a custom rate limit on a Claude workspace a while back and now want it to follow the organization's limit again. How do I undo it?**

Send `null` as the value for that limiter type to the Set Workspace Rate Limits endpoint in the beta organization API, `POST /v1/organizations/workspaces/{workspace_id}/rate_limits/{rate_limit_id}`. That clears the workspace override, and the workspace falls back to the organization limit:

```json
{
  "limits": [
    {
      "type": "input_tokens_per_minute",
      "value": null
    }
  ]
}
```

An integer `value` does the opposite: it sets the workspace override for that type. Integers from 0 up to 9007199254740991 are allowed. Note that `0` is an integer, so it sets an override of zero and does not clear anything.